**Coverage as the stated job of the finding stage**

Coverage, in a Claude Sonnet 5 code-review harness, means surfacing every issue, doubtful and minor ones included, without trimming the list. When the harness has another stage that handles verification, deduplication or ranking, the prompt for the finding stage should name coverage as the model's job there and rule out filtering. The instruction needs to be explicit.